Caffeine's listing in the Claude marketplace says that apps built with the Caffeine AI app builder are more than tools. Their data, it claims, becomes "a living model of your business" that the user can simply ask. The example it gives is the plain-language question "which project is most profitable?", which returns an answer instead of requiring the user to build a dashboard.